Lena's PEM file contains only her company's two private certificate authorities. She wonders whether she must paste the public roots into it by hand so the runner can verify its clone, and she has started a script to concatenate the files.

For the runner's own git, Claude Code already does that merge. Lena runs a self-hosted environment (public beta, Team and Enterprise plans) whose sessions use Anthropic-managed git, the mode that routes git traffic through Anthropic. With `GIT_SSL_CAINFO` set on a runner at v2.1.283 or later, the runner's own clone and fetches run without the variable. They check Anthropic-managed git against a per-session certificate file that the runner writes, built from the host's system CA bundle plus the certificates in her file.

She sets `GIT_SSL_CAINFO=/etc/ssl/corp-ca.pem` and confirms that the host has a system CA bundle. If the runner can't build the file, git uses her file as it is.